A data scientist has rebuilt his reporting agent so that Claude calls tools from code it writes, and he needs numbers to show colleagues what changed. He is unsure what to log.

The Claude Cookbook's Python tutorial on Programmatic Tool Calling (PTC), where Claude's code invokes tools in the Code Execution environment, reported three metrics for an agent run: API calls to Claude, total tokens used and total elapsed time. Published November 24, 2025 and run with `claude-sonnet-4-6`, it printed the call count by counting assistant messages in `conversation_ptc`, the run's conversation history:

```python
print(
f" Total API calls to Claude: {len([m for m in conversation_ptc if m['role'] == 'assistant'])}"
)
print(f" Total tokens used: {total_tokens_ptc:,}")
print(f" Total time taken: {elapsed_time_ptc:.2f}s")
```

The message count gave 3 for the PTC run. The tutorial's later comparison table, filled from a different variable, `api_count_with_ptc`, listed 4.